LlamaParse is a plugin listed in the Claude marketplace. It connects Claude to the LlamaParse service so that Claude can read documents, search them, and pull structured data out of them. The listing sums up the purpose in one line: "Turn your documents into agent-ready context for Claude". The plugin has one stated prerequisite, which is that the user needs a LlamaParse account.